**Worked example: budgeting a Claude Opus 5.6 coding agent**

A team plans to run a coding agent on Claude Opus 5.6, the model released on December 21, 2026, for long-running agentic coding and knowledge work. Its model ID is `claude-opus-5-6`. The team estimates 30 million input tokens and 4 million output tokens a month.

The launch prices are $4 USD per MTok (million tokens) of input and $20 USD per MTok of output.

- Input: 30 MTok × $4 = $120
- Output: 4 MTok × $20 = $80
- Total: $200 USD a month

Next comes the question of where to run it. Claude Opus 5.6, like Claude Sonnet 5.6, is offered on these platforms:

- the Claude API
- Amazon Bedrock (`bedrock-runtime`)
- Claude Platform on AWS
- Claude Models on Google Cloud (Anthropic managed)
- Claude Models on Google Cloud (Google managed)
- Claude in Microsoft Foundry

The team already works on Google Cloud and wants quicker output for interactive sessions. Fast mode serves that need: it returns output faster at premium pricing, and both Google Cloud offerings support it for Claude Opus 5.6. One setting turns it on:

```json
{
  "speed": "fast"
}
```

On the Google managed offering, that setting goes on a Messages API request, and Google Cloud sets the prices. The $200 figure rests on the $4 and $20 rates, so it doesn't cover fast mode. The team has to price its fast mode traffic separately at the premium rates of the offering it chooses.